**Q: When a client hits hundreds of different hostnames through srt-proxy, what does minting a certificate for each one cost?**

One signature per new name. `srt-proxy`, the standalone proxy of Anthropic's Sandbox Runtime, TLS-terminates every CONNECT tunnel using the CA that the host passes in through `--ca-fd`, so it needs leaf certificates, the per-name certificates for those tunnels. It keeps leaf certificates for the 256 most recently used names. All of them share one key, which means a new name costs a signature and not a key generation. This is among the limits that bound the memory and CPU a client can make the proxy spend.